**Worked example: from triage to impact assessment in `ai-governance-legal`**

The AI Governance Plugin (`ai-governance-legal`) in Anthropic's claude-for-legal repository has one command for sorting a proposed AI use and another for assessing a use in depth. Two requests show how they differ.

A sales team proposes automatic lead scoring, and counsel runs triage:

```
/ai-governance-legal:use-case-triage "Sales team wants to use AI to score leads automatically"
```

Triage compares the proposal with the team's registry of use cases and classifies it as approved, conditional or never. It also flags missing assessments. The output reports four things: the risk tier, a registry match or gap, the required conditions, and whether an impact assessment is needed.

Separately, HR wants AI to screen resumes, and counsel runs an AI impact assessment (AIA):

```
/ai-governance-legal:aia-generation "AI-powered resume screening for HR"
```

This command works in four stages. It opens with intake questions, produces the impact assessment in the team's house format, runs a policy consistency check, and ends with mitigation conditions.

Counsel then reviews both drafts, aided by the safeguards that the plugin's README describes. Source tags on the citations separate those that came from a research tool from those that need checking. Privilege markers have been applied conservatively, with the aim that nothing is waived accidentally. Should the work lead to a consequential action such as filing, sending or executing, that step requires explicit confirmation first.